# Design note: when Claude Code proceeds without fresh organization settings, and when it waits

Claude Code fetches server-managed settings, an organization's administrator-maintained settings, from the server. A failed fetch has one of two outcomes.

## The session proceeds with a warning

With settings cached from an earlier successful fetch, the session runs on them, minus the withheld environment variables, and the warning says `using cached policy`. Without cached settings to apply, as on a machine that never fetched or last fetched over 24 hours ago, it runs with no server-managed settings and says `no remote policy applied`.

Claude Desktop's Code tab reports this as a conversation line when you send a message and adds a line on each change of fetch state. `Remote managed settings are still loading` means the session went ahead mid-fetch, `Remote managed settings did not load` means the fetch ended unanswered, and `Remote managed settings have now loaded` marks a later success and says whether a remote policy applies.

## The session is held back

If the organization's settings have to load first, the session does not start. The message reads, for example, "Claude Code couldn't reach Anthropic to load your organization's settings (could not connect). <Organization name> requires them before a session can start."

In the dialog titled `Claude Code can't start this session yet`, loading the settings closes the dialog and starts the session. Non-interactive mode and background sessions print the message and exit with status 1.

For `timed out`, `Anthropic returned an error` or `Anthropic asked it to retry shortly`, leave the dialog retrying or rerun the command later, and check status.anthropic.com if it recurs.